The digital risk analyst that Millennium and Anthropic were co-developing in August 2026 is powered by two things: Millennium's proprietary data and Claude. It is designed to tackle critical risk workflows. Millennium, an alternative investment management firm, already used Claude, and the analyst extends that use by helping risk managers expedite and enrich their analysis of risk positions.